**Q: I enabled our allowlist before adding one extension, and now it's disabled for half my team. If I add it now, does everybody have to reinstall?**

Not if they got it from the in-app registry. On Team and Enterprise plans, a desktop extension that was turned off by the desktop extension allowlist turns back on after an Owner adds it to the allowlist. The change takes effect the next time the Claude desktop app checks the allowlist, and the user doesn't need to reinstall anything. This automatic recovery applies only to extensions installed from the in-app registry. Anyone who installed the extension from a file will see it stay off and must install the allowlisted copy from the registry.